A conversation that cannot stop and wait for a summary rules out the Claude API's compaction at a token threshold (beta), since that executes within the very request that hits the threshold. What works is sending the summary request alongside ongoing work and swapping in the resulting block on arrival. This is compaction in the background, part of the beta feature compaction on demand, and it also works together with retaining recent turns verbatim.